No beta namespace is needed to work with containers from the Anthropic Go SDK: the ordinary `client.Messages.New` call handles loading Agent Skills as well as passing back a container id. The first job uses the `OfContainers` variant and the second, when no skills are involved, uses `OfString`. Both belong to `anthropic.MessageCreateParamsContainerUnion`, the union type set on the `Container` field of `anthropic.MessageNewParams`.

```go
params := anthropic.MessageNewParams{
    Model:     "claude-opus-5-6",
    MaxTokens: 16000,
    Container: anthropic.MessageCreateParamsContainerUnion{
        OfString: anthropic.String(id), // or OfContainers: &anthropic.ContainerParams{Skills: skills}
    },
}
```